**One script in Python, one service in TypeScript. How different is the first Claude call in each?**

Barely different. Install the Anthropic Python SDK with `pip install anthropic` and the TypeScript SDK with `npm install @anthropic-ai/sdk`. Both clients are constructed with no arguments, and both expose `client.messages.create`, which you await in TypeScript. The parameters match as well: `model` (here Claude Opus 5.6), `max_tokens`, and a `messages` list with a single `user` entry. Either way, the reply is in `message.content`.

```python
import anthropic

client = anthropic.Anthropic()
message = client.messages.create(
    model="claude-opus-5-6",
    max_tokens=1024,
    messages=[{"role": "user", "content": "Name three rivers."}],
)
print(message.content)
```

```typescript
import Anthropic from "@anthropic-ai/sdk";

const client = new Anthropic();
const message = await client.messages.create({
  model: "claude-opus-5-6",
  max_tokens: 1024,
  messages: [{ role: "user", content: "Name three rivers." }]
});
console.log(message.content);
```